Every request from a car-rental helpdesk bot has three parts: rental terms sent many times before, a newly added branch fact sheet, and the customer's question. The developer wants to see how much of each call was reused, newly stored, or processed as usual.

Prompt caching on the Claude API reports exactly this in the response's `usage`, splitting the request by position relative to the cache breakpoint, the point marked with `cache_control`.

| Field | Position | Meaning |
| --- | --- | --- |
| `cache_read_input_tokens` | Before the breakpoint | Already cached (reads) |
| `cache_creation_input_tokens` | Before the breakpoint | Being cached now (writes) |
| `input_tokens` | After the last breakpoint | Not eligible for cache |

With the breakpoint at the end of the fact sheet and the terms still cached, the terms count as reads, the fact sheet as writes, and the question as `input_tokens`.